At a `schema_enforcement_failed` stop, the Claude SDK tool runner (beta) exits its loop, unless your code changes the messages during that turn. This stop reason comes from models later than Claude 5.5 and signals the rare response that doesn't match your schema. With a JSON output format, the runner can raise a parse error instead. Look for the value on the final message, as in Python:

```python
final_message = runner.until_done()
if final_message.stop_reason == "schema_enforcement_failed":
    print("Output did not match the schema")
```

A retry means creating a new runner that leaves the failed turn out.